**Controlling how much work the model does by default**

The more work a model puts into a response, the more tokens that response costs. Claude Enterprise calls this amount of work effort, and it lets an organization choose a starting value for it in the same way that it chooses a starting model. The value can be set for the whole organization or for a single role. A beta setting makes each new conversation begin on the chosen model and effort. The starting value itself is the default effort level.